**Keeping a long-running `ant` CLI shell federated with Okta**

A shell session that runs `ant` CLI commands against the Claude API over many hours needs a continuing supply of fresh Okta tokens for Workload Identity Federation. The approach is a timed job that requests a new token from Okta and overwrites the token file. This works because `ant` goes back to the file each time it performs an exchange. The file to refresh is the one that `ANTHROPIC_IDENTITY_TOKEN_FILE` points to.